Oren coordinates volunteers for a regional food bank and arrives at Anthropic's Agent SDK workshop with an idea already formed: an agent that helps plan weekly shifts. The ready-made scenarios cover executive briefings, support tickets, incidents and account renewals, and none of them resembles his work.

The `freeform/` breakout exists for participants like him. Breakouts, the `02-breakouts` part of the `anthropics/agent-sdk-workshop` repository, are exercises in assembling an agent from pre-built tools and sub-agents. Where the others come with a set use case, `freeform/` is a blank canvas with the full component library, meant for someone who has their own use case in mind. It has the same shape as every other breakout, so Oren puts his component picks and system prompt in `config.py` and runs `./workshop breakout <name>`.